An IT trainer at a university missed a talk about agents on Azure and saw that it was being shown again. He wondered whether the second showing would be a fresh live presentation and whether he could still ask anything. The event was the rebroadcast of the webinar "Claude in Microsoft Foundry: Tool Integrations in Practice," and it was pre-recorded: it replayed a session originally held on 3 September. The presentation itself was therefore fixed in advance. Questions were still possible during the rebroadcast, because Anthropic team members were in the chat live to answer them. For the trainer, that meant watching the recorded talk by Amanda Wong of Anthropic and Haoran Cheng of Microsoft while typing his questions into the chat for the Anthropic staff.